**How do I get citations down to the sentence level?**

*Claude's answer used my authentication sentence, yet `cited_text` also included the rate limits from the same paragraph. Can I make it quote only the relevant part?*

Yes, by changing how you chunk the content. For `search_result` blocks in the Messages API, the smallest citable unit is the text block. A citation covers whole blocks and never a substring, so `cited_text` can contain sentences the answer didn't use. Split the `content` array into smaller blocks:

```json
"content": [
  {"type": "text", "text": "Authentication: All API requests require an API key."},
  {"type": "text", "text": "Rate Limits: The API allows 1000 requests per hour per key."}
]
```

Now a citation can point to the authentication block alone. With everything in one block, every citation returns the full text.